**`--git-host-rewrite <from>=<to>`**

This runner flag for Claude Code self-hosted environments (public beta, Team and Enterprise plans) swaps one hostname for another in a repository URL before clone. It exists for split-horizon DNS, a setup in which Anthropic reaches your git host through an external hostname while the runners in your network must use an internal one. Host rewriting is applied before `--git-ssh-rewrite`, the flag that converts HTTPS URLs to SSH form. If you pass both, give the SSH flag the internal hostname:

```
--git-host-rewrite git.example.com=git.internal.example.com --git-ssh-rewrite git.internal.example.com
```